Three Opus generations have piled up inside a real-estate appraisal tool: report drafting on Claude Opus 5.5, comparison tables on Claude Opus 4.8, and an old photo-caption job on Claude Opus 4.1. The developer wants one model everywhere and asks what Claude Opus 5.6 does to each line of the budget.

For report drafting, prices don't move, because Claude Opus 5.6 has the same prices as Claude Opus 5.5. For the tables, the per-token price drops: Claude Opus 5.6 costs less per token than Claude Opus 5, 4.8, 4.7, 4.6, 4.5 and 4.1.

The caption job needs more care. Compared with Claude Opus 4.6, 4.5 and 4.1, the same text can take more tokens on Claude Opus 5.6. A lower rate applied to a larger token count may save less than the rate alone suggests, so the old counts shouldn't be reused for that estimate.